**A dimmed error line inside a mod's drawing**

Suppose a Claude Code mod's drawing in the terminal looks normal except for one spot, where a dimmed line reads `my-mod: Client client/spinner.js: boom`. That line is a stand-in for a region whose code failed. It names the mod and the file involved, here `client/spinner.js`. The element behind it is a `Client`, which hands its region to a separate file of the mod. Claude Code substitutes the line for that one element and goes on showing the rest of the drawing.